**Self-hosted environments in Claude Code**

A self-hosted environment is a Claude Code setup in which cloud sessions execute on a runner image that your own organization builds and maintains. The contents of that image, including any custom tools, are therefore your responsibility, and new versions of it are yours to test before they reach a production environment. The feature is in public beta and is offered on Team and Enterprise plans.